**Q: What does compaction on the Claude API actually do to my conversation? I assumed it just drops the oldest messages.**

It summarizes them. Server-side compaction condenses the earlier parts of a conversation into a summary, and the work happens automatically on the server, not in your application code. Because of that summarizing step, the conversation can carry on beyond the point where it would have hit the context window limit. You may be thinking of chat interfaces such as claude.ai, which can manage the window on a rolling "first in, first out" basis; compaction is a summarization mechanism instead. It is a beta feature for Claude 4.6 and later models and Claude Mythos Preview.